A quick test that Python code can reach Claude through an AWS account needs a model ID, a token limit and one user message. Organizations under Zero Data Retention (ZDR) should first check whether the arrangement applies to Claude Opus 5.6, the model used below. The class that makes the call on Claude Platform on AWS is `AnthropicAWS`, the beta SDK client:

```python
from anthropic import AnthropicAWS

client = AnthropicAWS()
message = client.messages.create(
    model="claude-opus-5-6",
    max_tokens=1024,
    messages=[{"role": "user", "content": "Hello!"}],
)
```